Amazon Bedrock is the exception among platforms when naming Claude Sonnet 4.6. There the model sits on the `bedrock-runtime` endpoint, is called through the InvokeModel and Converse APIs, and takes a Bedrock-style model ID:

```
global.anthropic.claude-sonnet-4-6
```

The Claude API, Microsoft Foundry, Claude Platform on AWS and Claude Models on Google Cloud (both Google managed and Anthropic managed) all use the shorter form:

```
claude-sonnet-4-6
```